`InitOptions` is the interface of initialization options for `VideoClient` in the Zoom Video SDK for Web, and all four of its fields are optional booleans. `patchJsMedia` patches JS media, with `true` as the value recommended in the Zoom plugin's reference. `webrtc` enables WebRTC mode for HD, `enforceMultipleVideos` forces multi-video mode, and `stayAwake` prevents screen sleep.

```typescript
interface InitOptions {
  patchJsMedia?: boolean;      // Patch JS media (recommended: true)
  webrtc?: boolean;            // Enable WebRTC mode for HD
  enforceMultipleVideos?: boolean; // Force multi-video mode
  stayAwake?: boolean;         // Prevent screen sleep
}
```